**The top-level `system` field in a switchable orchestration mode**

The top-level `system` field holds one constant, `SYSTEM_PROMPT`, for the entire session in Anthropic's Python orchestration mode example for the Claude API. An orchestration mode is a session switch that makes parallel subagent fan-out the default for substantive requests. Its state never enters that field. Mode changes travel as system-role entries inside `messages`, so the cached prefix survives each toggle. These mid-conversation system messages work only on the models and platforms that support them.

```python
SYSTEM_PROMPT = (
    "You are a helpful general-purpose agent. Answer the user's request directly."
)
# a mode change is carried as an entry in messages:
{"role": "system", "content": MODE_EXIT}
```